**Keeping a Claude Code question open while its countdown runs**

A 20-second countdown on one of Claude's multiple-choice questions in Claude Code means the dialog is about to close and let Claude continue without your answer. To get more time, press any key, which starts the timer over. Time also doesn't tick away as long as the terminal reports its window as focused. This timer belongs to the `AskUserQuestion` tool and exists only when you have set `askUserQuestionTimeout` to `60s`, `5m`, or `10m`; background sessions, screen reader mode, and Remote Control sessions wait for an answer instead.